`UserPromptSubmit` is a hook event in the Claude Agent SDK for Python. A hook is a callback that the SDK runs automatically on a lifecycle event, and this one fires every time a user message is about to be sent to the model. It is registered through the `hooks` option of `ClaudeAgentOptions`, keyed by the event name. The Agent SDK workshop demo registers its memory-reading hook like this:

```python
hooks = {"UserPromptSubmit": [memory_hook]}
```